"Switch models when a message is flagged" is the toggle that controls automatic model switching for Claude Sonnet 5.6 and Claude Sonnet 5.5. It is on by default in the Claude apps and Claude Code and can be turned off anytime under Settings > Capabilities, or under Config > MODEL & OUTPUT in Claude Code. With it off, a request that would fall back to another model pauses the chat instead. The user can then edit the message and retry on Sonnet 5.6 or Sonnet 5.5, or manually send the same message to a different model. On the Claude API, automatic switching isn't active by default.